To display a remote picture in an MCP app widget, the MCP server should download it and deliver it inside the tool result payload as a `data:` URL. The `build-mcp-app` skill in Anthropic's `mcp-server-dev` plugin recommends this server-side route because pointing the widget's `<img src>` at an outside address yields a broken image. Referrer hotlink blocking is one cause, and the other is the `img-src` rule in the iframe's Content-Security-Policy.